**Q: Our legacy repository is huge. With the code-modernization plugin for Claude Code, can it stay where it is, or do I have to move it into the workspace?**

It can stay put. The plugin expects a system's code at `legacy/$system`, where `$system` is the name you give the system. That path may hold a copy or a symlink to the real location, and the symlink is how a large repository avoids moving. Nothing is ever copied for you.

The `modernize-preflight` command has Claude state in one line, before starting, where the path points (using `readlink legacy/$system`, or saying "a directory in this workspace"). It also tells Claude never to modify anything under `legacy/$system`.